An engineer who works across several languages is porting a helper from one of Anthropic's other client libraries into Rust. He is unsure which parts to copy faithfully and which to rewrite in a Rust style.

The library design rules in the CLAUDE.md guide of the anthropic-sdk-rust repository split the question in two. Behavior matches the other SDKs: helper and option names, defaults, wire values, retry rules, credential precedence and environment variables. Structure, naming style and API shape come from the language itself, which here is Rust. His port therefore keeps the same default values and reads the same environment variables, while its types are shaped the way Rust code is shaped.

If he has to depart from the other SDKs somewhere, he records that divergence in the PR description, not in a code comment.